**Q: Is there an official way to work with SingleStore from Claude Code, or only community add-ons?**

There is an official one. SingleStore itself makes a plugin, listed in the Claude plugin marketplace under the name Singlestore, and the listing calls it the "Official SingleStore plugin for Claude Code." It provides four things: a hosted connection over MCP (Model Context Protocol, the standard that lets Claude Code talk to outside tools and data), schema exploration, read-only Starter queries, and helpers for running SingleStore locally in Docker. The listing has an Add to Claude button and names SingleStore as the maker.